`otlp_endpoint` is the setting that tells Claude for M365, the Claude add-ins for Excel, PowerPoint, Word, and Outlook, where a custom OpenTelemetry collector lives. It takes the collector's base URL, written as a full URL that starts with `https://` and does not end in `/v1/traces`. The add-in builds the final paths itself, appending `/v1/traces` for spans and `/v1/logs` for log records. A correct value looks like this:

```text
https://otel-collector.example.com
```